A plant reader looking at join failures gets, for each kind that occurred, a one-line statement of what it means for the plant and two or three real rows shown before and after. The same block names the class in plain words instead of by number, counts the affected records and those that would join once fixed, and either proposes a correction or says outright that no automatic fix exists. This per-class layout is the reporting shape of the data quality report produced by the data-consolidate skill in Claude for Manufacturing.